A teacher who requests a differentiated science lesson without naming the tiers is meant to get a single question first, which opens: "I'll differentiate this into below / at / above grade-level tiers — are those the right three? And any specific learner needs I should know about (ELL levels, IEP goal areas)?" A teacher who has already set the scope gets no such question, because defaults are applied silently. Both instructions to Claude come from rule R8 (scope and defaults) in `references/science.md` of the `k12-lesson-differentiation` skill, in anthropics/k12-teacher-skills.